**Q: Got `notifications/events/list_changed` in my MCP client. Now what?**

Call `events/list` again. The MCP Events extension (SEP-3415, Final, created 2026-10-05) says a client that receives this notification SHOULD re-fetch the list to refresh its registry of event types, that is, its local record of each type's name, description, delivery modes, `inputSchema` and `payloadSchema`. The server sends the notification when event types were added or removed at runtime or when a type's descriptor changed, so your cached copy may be out of date.

If you already handle `notifications/tools/list_changed` or `notifications/resources/list_changed`, the pattern is the same: the notification arrives, and you list again. `events/list` is paginated like `tools/list`, so follow `nextCursor` when it is present.